**Do I need to write a temp file first? My meeting notes only exist in a Ruby variable, and I want them stored as a file for Claude.**

A temp file isn't necessary. The Files API in the Anthropic Ruby SDK accepts content that's already in memory. Pass the content as the first argument of `Anthropic::FilePart.new`, give it a `filename:` and a `content_type:`, and hand the result to `client.files.upload` as `file:`.

```ruby
content = "Agreed to ship on Friday."

file = client.files.upload(
  file: Anthropic::FilePart.new(content, filename: "notes.txt", content_type: "text/plain")
)
```

The `String` here is the file's contents and is never opened as a path. When the data does live on disk, wrap a `Pathname` instead. `client.files` requires Ruby SDK 1.64.0 or later and takes no beta header.